Which hostnames and ports are involved in running an MCP tunnel in Claude Enterprise, and what are the forward proxy settings? These questions concern the network around the tunnel stack, the deployment on a cluster or host that routes requests from Claude to MCP servers. Among the four reference pages for Claude Enterprise tunnels, the one that documents hostnames, ports, and forward proxy settings is titled Network requirements.